Someone on a knitting-pattern converter team built a slider from 1 to 10 labelled "thoroughness" and planned to send the number along when saving each agent. The developer wiring it up needs to know what the platform actually takes.

Claude Managed Agents (beta) exposes this as `effort` in the agent's `model` config object, and it uses five named levels: `low`, `medium`, `high`, `xhigh` and `max`. The slider should therefore have five stops, each mapped to one of those names.

A level can be written in two ways, as a plain string or wrapped in an object under `type`. In TypeScript, either value works for `model` in `client.beta.agents.create`:

```typescript
model: { id: "claude-opus-5-6", effort: "high" }
model: { id: "claude-opus-5-6", effort: { type: "high" } }
```

If the app later overrides `model` for a single session, it has to send `effort` again, because the agent's level isn't carried over.